An IT administrator keeps an inventory of the add-ons that colleagues use with Claude. When an analyst asks for a web search plugin from Oxylabs, the administrator needs to record what comes in the package and which address it talks to.

The Claude marketplace listing for the Oxylabs Web API plugin names three items under "What's included". The first is a connection that shares the plugin's name, Oxylabs Web API, and it connects to `mcp.oxylabs.io`. The other two are components named `oxylabs-web-api` and `oxylabs-web-research`. The `oxylabs-web-api` component searches the live web and reads web pages, while `oxylabs-web-research` answers a question from live web sources with citations. The administrator's inventory entry therefore lists one connection, with its host `mcp.oxylabs.io`, and those two component names.